**The `findings` lists in a Claude Approvals policy**

The `findings` lists in a Claude Approvals policy name who can turn a `claude/code_review` answer from `fail` into `pass` by closing the Important findings. `claude/code_review` is the prebuilt classifier that reports whether Code Review passed, and it answers `fail` when a review finished with an Important finding open. Claude Approvals is in public beta for organizations on Team and Enterprise plans.